# One customer's credit, from first link to empty balance

Linked billing is part of Claude Platform OAuth, a beta service on the Claude API. A customer links their Claude organization to your app, and your requests can then be billed to them. Following one organization over time shows how the error for "no money" changes with the moment.

**Before billing exists.** A new organization can link without having set up billing. Requests billed to it are refused with 403 `user_profile_not_billable`, not with a 402. The customer buys credits on their Billing page (platform.claude.com/spending/billing), and you send the request again.

**Just after a purchase.** A purchase can take some time to apply. In that window the 403 can continue, or 402 `linked_organization_spend_limit_reached` can appear. Try again later.

**Empty on arrival.** Once billing is set up, a request that finds no credit gets `linked_organization_spend_limit_reached`. A balance above $0 USD doesn't rule this out, because some credits can't pay for linked billing requests.

**Empty midway.** When credit runs out after Claude has begun its reply, the code is `linked_organization_billing_unavailable`. Exhausted credit is the usual reason for such a cut, but a suspension of the organization can also cause one.

The last stage is the easiest to miss when streaming from `/v1/messages`. The status line has already said `200`, so the failure travels as an `error` event: `error.type` is `billing_error`, and `error.details.error_code` is `linked_organization_billing_unavailable`. Code that only catches the Anthropic SDK's class for a 402 (`PaymentRequiredError` in Python) doesn't see it, because that class doesn't catch the in-stream error.